Reading a long period from the Claude API's legacy Messages usage report (`GET /v1/organizations/usage_report/messages`) can take several requests, because the endpoint is paginated. A response signals remaining results with `has_more` and supplies an opaque cursor for them. On the final page `has_more` is false and the cursor is `null`. The cursor arrives in the `next_page` field and goes back to the endpoint in the optional `page` query parameter. This excerpt shows a response with more results to fetch.

```json
{
  "has_more": true,
  "next_page": "page_MjAyNS0wNS0xNFQwMDowMDowMFo="
}
```